**The Atlassian connector and Confluence in an "Ask the Company" agent**

The Atlassian connector covers both Jira and Confluence, and it is how Claude Cowork gets access to Confluence. In an "Ask the Company" agent, an internal agent that answers engineers' questions across company systems, Confluence has a specific job: Claude searches the wiki and runbooks there to find the documented answer first.